**Q: If a new risk turns up mid-trial, what do enrolled participants hear under Anthropic's clinical trial protocol skill?**

Subsection 8.3.7 has participants informed in three situations: new safety information may affect risk/benefit or their willingness to participate, a SUSAR (Suspected Unexpected Serious Adverse Reaction) occurs at their site or another one, or the protocol is amended to address new risks. The investigator notifies them, provides a written summary, allows questions and documents the notification in study records.

When new risks are identified, the consent form is amended and submitted to the IRB for approval. Currently enrolled participants are re-consented, and new participants sign the updated form. Participants always keep the right to withdraw.